**Q: Before I rely on "a model switch won't break preserved thinking," which models and settings was that actually seen on?**

The rules for switching models mid-conversation were observed on the Claude API with four models:

- `claude-opus-5`
- `claude-opus-5-5`
- `claude-fable-5`
- `claude-fable-5-1`

Both modes of `prefix_mismatch_behavior` were covered, `"error"` and `"drop_block"`. That setting controls what happens when the conversation before a replayed `thinking` block has been edited.

The behavior, as of 2026-09-03, is that a switch does not fail the request in either mode, and a block that the current model cannot read is dropped rather than rejected. Whether the earlier reasoning is used depends on the direction of the switch.